**Which findings must be fixed for a marketplace to pass?**

Of the per-plugin findings in a validation report from the Claude Enterprise Plugins API, only those that would cause a synchronization to skip the plugin fail the check. A top-level `bin/` directory is one such finding. It is listed in `plugin_errors` in the shape `{name, error, error_code}`, with the code `marketplace_sync_bin_directory_not_allowed`, and a single entry makes `valid` false. An extra top-level key like `owners` in `plugin.json` is milder: it is filed under `plugin_warnings` as `marketplace_sync_plugin_unrecognized_keys` and has no effect on `valid`.